**Can a published MCP server entry be edited or its version reused?**

Metadata that has been published to the MCP Registry (currently a preview) is fixed and cannot be altered afterward, including the version string itself. Reusing a version is also ruled out, because every publication of a Model Context Protocol (MCP) server MUST carry its own distinct value. Changed metadata consequently goes out as another publication, with a value not used before in the `version` field of `server.json`.